A senior engineer joins an incident channel where build machines are failing and three people are already floating explanations. He has a feeling the team has been through this before.

The example runner-infra triage reference in Anthropic's oncall-kit, a fictional worked example for CI runner failures, keeps its Known causes part to one instruction: "Check `lessons.md` for entries tagged `#runner-infra` before theorizing." The order is the point, with recorded causes consulted first and new theories after. This fits the kit's on-call loop, in which Claude watches a fix land and writes down what was learned so that the next incident starts smarter. The engineer opens `lessons.md`, looks for the `#runner-infra` tag, and compares those entries with the current symptoms before anyone builds a new hypothesis.